Three questions serve as a checklist when wiring an MCP server into Claude Managed Agents from PHP. Does the agent know the server's name and URL? That declaration, with no auth, belongs in `mcpServers:`. Does a toolset refer to the server by name? That entry belongs in the agent's `tools:`. Can the session reach credentials for the URL? They live in a vault, listed in the session's `vaultIDs:`. These beta calls assume Claude PHP SDK 1.0.0+; earlier versions require `type:` on most `::with()` calls.

```php
use Anthropic\Beta\Agents\BetaManagedAgentsMCPToolsetParams;
use Anthropic\Beta\Agents\BetaManagedAgentsURLMCPServerParams;

$server = BetaManagedAgentsURLMCPServerParams::with(
    name: 'github',
    url: 'https://api.githubcopilot.com/mcp/',
);
$toolset = BetaManagedAgentsMCPToolsetParams::with(mcpServerName: 'github');

$agent = $client->beta->agents->create(
    name: 'GitHub Assistant',
    model: 'claude-opus-5-6',
    mcpServers: [$server],
    tools: [$toolset],
);

$session = $client->beta->sessions->create(
    agent: $agent->id,
    environmentID: $environment->id,
    asyncTools: ['type' => 'enabled'],
    vaultIDs: [$vault->id],
);
```